**An Enterprise customer reports no sign-up option in Claude**

A customer whose account belongs to a Claude Enterprise organization adds your connector and is never offered sign-up through Claude. That's expected behavior, because Claude doesn't present the offer to people in Enterprise organizations. The one exception is your connector's test page on claude.ai, where an Enterprise account can still be shown it. The offer in question is the **Continue with Claude** dialog box, from the beta feature sign-up from your connector.